Halfway through a sandboxed agent's task, the platform engineer supervising it decides that a host it has been calling should now be off limits. She needs to know how soon a changed list bites, and whether the answer depends on the operating system.

In Anthropic's Sandbox Runtime (srt), `--control-fd` is a descriptor over which the caller sends complete JSON configs, one per line, while the command runs. Once srt accepts a line, `network.allowedDomains`, `deniedDomains` (with `deniedDomainReasons`) and `deniedResolvedAddresses` take effect on the next connection, on every platform. The proxy that filters the sandbox's traffic consults these lists per request, and the resolved-address check is rebuilt from the same line.

Two more settings update the same way because the proxy also reads them per request: `network.mitmProxy` and `network.tlsTerminate.excludeDomains`. She sends a full config with the host in `deniedDomains`, and the agent's next connection is checked against it.